An error handler for the Claude Tag API, which is in beta for Claude Enterprise organizations only, should fall back to the HTTP status whenever it meets an unlisted error code. The documented groups map to statuses this way: `403` for access errors and `400` for settings and channel errors. The one settings error that returns `404` instead is `environment_not_found`. When a message says something like "this place runs on a restricted runner pool", it is talking about a channel or workspace.